A freelance wedding photographer keeps her clients' galleries on Pinata and spends much of her day working in Claude. She wants to put new files up, send them to couples and tidy older ones without leaving Claude for another window.

The Pinata plugin addresses this. It is listed in the Claude marketplace on claude.com, at https://claude.com/marketplace/plugins/pinata, and its listing describes its purpose as "Upload, share and manage files on Pinata from Claude". Those three actions match her three chores: uploading new photos, sharing them, and managing what is already stored.

She can also see who stands behind it. The plugin is made by Pinata, and the listing carries the label "Anthropic verified". Her next step is to open that marketplace page, where the Pinata plugin is presented.